**Now that server-side fallback is on, can I delete my refusal handling code for the Claude API? An answer is guaranteed, I assume.**

Keep that code. Server-side fallback, which retries a refused request on another model for you, excludes some refusal categories and never retries them. A request that's declined in one of those categories comes back to your application as a refusal, with `stop_reason` set to `refusal`.

When that happens, look at `stop_details.category`. Anthropic's refusal categories reference says which categories server-side fallback leaves alone and what to do for them instead. Don't resend blindly: once a refusal has got past fallback, retry it on another model yourself only if the category allows it.